A fund administrator trains two junior staff on how to phrase requests to Claude Code. One asks whether mentioning a client's wallets will kick off the long, eight-part setup by accident.

In the TRES Finance plugin, the `tres-onboarding` skill is meant to trigger only when the user explicitly wants the full pipeline for a new entity, customer or account. Its description lists example wordings, including "onboard a new entity", "set up a new account in TRES" and "run the full onboarding flow". It also says not to trigger for individual tasks, because those have their own dedicated skills in the plugin.

The administrator's advice follows from that: staff who want the complete setup for a new client should say so directly, using words like those examples, and staff who want a single task should name only that task.